**Q: I'm tired of hand-writing the loop that executes tools for Claude and posts the results back. I'd also like my own code to run around every request. Do the Anthropic SDKs help?**

They have a feature for each. The tool runner is an SDK helper that takes over the tool-use loop: when Claude calls one of your tools, the runner executes it and sends the result back.

SDK middleware addresses your second wish. It is a hook in the Anthropic SDKs that runs your code at two points, before each request is sent and after its response is received. The tool runner replaces your loop, while middleware wraps the individual requests.